**SDK thread helper: automatic for refusals, manual for schema failures**

The SDK thread helper for Claude message threads (beta) treats two bad outcomes differently. After `stop_reason: "refusal"`, it discards the refused turn and opens a new thread on its next turn, with no work from you. After output that doesn't match your schema, it can hold on to the response. Look at the helper's params: if they end with that `assistant` message, take it out of `messages` before creating the replacement thread.